**Q: How does Anthropic's own business development team describe the role Claude plays for them?**

John Albert, a business development rep at Anthropic, summed it up in his August 7, 2026 article "How Anthropic's business development team uses Claude to run inbound and outbound at scale." He wrote that three things together turn Claude into "an always-on business development partner": the team's skills, its scheduled tasks, and the context the team has curated. His examples include an inbox skill that runs every hour and drafts replies, a skill that prospects across his accounts overnight as a scheduled task, and a sales knowledge base that Claude reads before drafting any reply.